**Worked example: two date calculations in one batch call (Claude with Amazon Bedrock)**

An application gives Claude two tools: `add_duration`, which performs date calculations, and `batch_tool`, a developer-defined tool from the Claude Academy course "Claude with Amazon Bedrock" that invokes other tools simultaneously. A user writes:

> What is March 12th, 2025 + 50 days? Also, what is March 12th, 2025 + 100 days?

**Are the calls independent?** Both start from the same given date, and neither uses the other's result. Calls with no dependency between them can be parallelized. Even without a batch tool, Claude could in theory answer with one message holding two `add_duration` tool use parts (requests for a tool call), one per calculation.

**What does the batch request contain?** The input to `batch_tool` is a required array named `invocations`. Each item has two required string fields, `name` for the tool to call and `arguments` for that tool's arguments. Here the array has two items:

| Invocation | `name` | What `arguments` encodes as a JSON string |
|---|---|---|
| 1 | `add_duration` | March 12th, 2025 plus 50 days |
| 2 | `add_duration` | March 12th, 2025 plus 100 days |

**What does the log show?** With the batch tool implemented, the message log records one call to `batch_tool` rather than two separate tool calls. The two calculations appear inside it as sub-invocations, which effectively parallelizes them.

**Where else does this apply?** Dates are only an illustration. The pattern is particularly useful whenever a workflow has multiple independent operations that can run simultaneously, and in those cases it can significantly improve the efficiency of Claude's tool calling.